**Keeping Claude's file writes inside my repo**

*I'm building a coding helper with the Claude API's Python SDK. Its `write_file` tool takes `path` and `contents`. Both are required strings and I validate them. What else is needed before I open the file?*

Confine the path to a project root. The `path` value is model output, so treat it as untrusted. Schema validation confirms that it is a string, which says nothing about where it points. Resolve it against your root directory and refuse anything that lands outside:

```python
from pathlib import Path

ROOT = Path.cwd().resolve()

def confine(path: str) -> Path:
    target = (ROOT / path).resolve()
    if not target.is_relative_to(ROOT):
        raise PermissionError("path is outside the project root")
    return target
```

Run this check before any write happens, as a separate step from validating the input's shape.